**Q: Zoom cobrowse: max participants per session?**

One customer and up to five agents, according to the `zoom-cobrowse-sdk` skill in the partner-built Zoom plugin for Claude. In the Zoom Cobrowse SDK, the customer is the person whose browser page is shared, and agents are the support staff who join to view it. Each limit has its own error. Going beyond 1 customer in a session produces error 1012, `SESSION_CUSTOMER_COUNT_LIMIT`. Going beyond 5 agents produces error 1013, `SESSION_AGENT_COUNT_LIMIT`. So a sixth agent trying to join the same session would hit 1013, while a second customer would hit 1012.